**We're wrapping the Claude Dreams endpoints in our production backend. Can we count on the usual deprecation window before fields change?**

You can't. The Dreams API, which runs asynchronous jobs that read a memory store and past sessions and write a reorganized memory store, is in research preview. Its request and response shapes are volatile, and they may change without the deprecation period that applies to stable endpoints. That covers what you send and what comes back, including the `BetaDream` object returned by `GET /v1/dreams/{dream_id}`. A wrapper that parses fields such as `status`, `outputs` or `usage` could therefore need updating without the notice you'd get on a stable Claude API endpoint.